The Zoom plugin's phone reference gives a four-part answer pattern for Zoom Phone Smart Embed sign-in or calling failures. First, confirm that the approved Smart Embed domain matches the real runtime origin exactly. Second, confirm that the `origin` parameter is domain-level where required and not path-mismatched. Third, verify the Zoom client's sign-in state and the account's licensing prerequisites. Fourth, add strict `postMessage` origin handling and validate the event init sequence. The Zoom plugin is a partner-built Claude plugin in anthropics/knowledge-work-plugins.